# Pull request comments on a nightly summary script (Anthropic TypeScript SDK)

The submitted code:

```typescript
const client = new Anthropic({ timeout: 60 * 1000, logLevel: "debug" });

const page = await client.messages.batches.list({ limit: 20 });
for (const messageBatch of page.data) {
  console.log(messageBatch);
}

await client.messages.create({
  max_tokens: 40000,
  messages: [{ role: "user", content: "Summarize last night's runs." }],
  model: "claude-opus-5-6"
});
```

**Comment 1, on `timeout`.** This option has a side effect. The SDK normally rejects non-streaming Messages requests whose `max_tokens` exceeds 21,333, but any `timeout` on the client or request switches that check off. It is the option to pick only when you can neither stream nor bring `max_tokens` down to 21,333 or less, and this script could do either.

**Comment 2, on `max_tokens: 40000`.** A large value without streaming is exposed to networks that might drop idle connections, in which case the call can fail or time out before Anthropic's response arrives. Please move this to the streaming Messages API.

**Comment 3, on `page.data`.** It contains a single page of Message Batches. To continue by hand, declare `page` with `let` and advance:

```typescript
while (page.hasNextPage()) {
  page = await page.getNextPage();
  for (const messageBatch of page.data) console.log(messageBatch);
}
```

**Comment 4, on `logLevel: "debug"`.** As written, the prompt and the reply can land in the log, because this level prints headers and most bodies. Certain authentication headers, `authorization` and `x-api-key` among them, are redacted, while sensitive body content might not be. After the change in comment 2, the streamed response body won't be logged, unless an event can't be parsed. File upload and download bodies and the bodies of retried error responses are omitted too.